**Mismatched credentials on Amazon Bedrock and Google managed Claude models**

Amazon Bedrock and Claude Models on Google Cloud (Google managed) tie a fallback credit token to the caller identity, and they have no workspaces. The token, from the beta `fallback-credit-2026-07-01`, keeps a retry of a refused request from paying again to cache the conversation. If such a retry hits the wrong-organization error, send it again with the same credentials that sent the refused request. Code that matches error text should allow for a difference here: the 400 `invalid_request_error` that otherwise ends with `this organization` ends with `this account` on these platforms.